To attach a Skill (a package of instructions, executable code and resources) to a Claude API request, a Python developer names it inside the `container` parameter:

```python
container={"skills": [{"type": "anthropic", "skill_id": "pptx", "version": "latest"}]}
```

The standard `client.messages.create()` call is the wrong place for this, because `container` exists only in the beta API. As of the Claude Cookbook's "Introduction to Claude Skills" tutorial from October 14, 2025, the correct entry point in the Anthropic Python SDK for any Skills request is therefore `client.beta.messages.create()`.